A freelance photographer named Idris has a current account, a savings account and two cards, all tracked in PocketSmith. He suspects his equipment purchases are scattered across them, and he wants to see them together without opening each account in turn.

With the PocketSmith Complete Access connector from the Claude marketplace, Claude works with his live PocketSmith data. The listing says a user can search, filter and categorize transactions in plain language and investigate patterns across all accounts. Idris can describe the purchases he means in everyday words, narrow the results, and have them categorized.

The same connector lets him check balances and review how his data is already organized, namely his categories, labels and saved searches. Among its listed tools are `get_account` and `get_category`.